**Claude Code and the Opus 5.6 sample prompts**

Claude Code constructs its own requests and writes its own prompts. Because of that, the sample prompt texts that Anthropic recommends for Claude Opus 5.6, such as the ones for focused research or progress updates, don't need to be added to Claude Code itself. Those patterns target a different audience: applications that call the Claude API directly, where the developer supplies the system prompt and the request parameters.